**Archived tunnel, switched-off key or full certificate slots**

Running setup against an archived MCP tunnel can't succeed, because archiving in Claude Enterprise is permanent; the answer is a new tunnel. A customer-managed encryption key that has been disabled or revoked also stops setup, and someone has to turn it on again. A tunnel with no slot left for another certificate authority (CA) logs `maximum of 2 non-archived certificates`, and you make room for the new CA. All three conditions are reported with status 400.